Expense approval is the scenario that Anthropic's Claude Managed Agents tutorials use to teach keeping a human in the loop. The agent in this scenario has a pair of custom tools, `decide()` and `escalate()`, and the lesson also covers the `requires_action` idle bounce. A developer who wants this human-gating pattern will find it in the tutorial named CMA_gate_human_in_the_loop.